Two secrets and two containers are on the desk of a developer at an aquarium, who is linking Claude to the tank-feeding MCP (Model Context Protocol) server. He has handed both secrets to both containers just to be safe and would like to know what each is really for.

MCP tunnels on Claude Platform (research preview; request access) need two credentials at runtime, and each has one user. The tunnel token authenticates the outbound connection made by cloudflared, Cloudflare's connector container. The server certificate is presented by the proxy, Anthropic's routing container, during the inner TLS handshake, the second handshake that runs between Anthropic's back end and the proxy.

One condition applies to the certificate: it must be signed by a CA registered on the tunnel. Generating the CA is only part of the work, since registration has to happen too.